**Can I show short status lines while Claude thinks?**

*I'd like my agent UI to give a brief hint about what's going on instead of a full reasoning summary. Does Messages API streaming offer anything like that?*

Two values of the thinking display setting fit, and both are in beta. That setting controls which text the streamed `thinking_delta` events contain.

With `"titles"`, you get short thinking titles that name what Claude is working on, and a single delta holds no more than one title. With `"updates"`, the deltas carry only progress updates, the notes that some models write between tool calls. Since only some models produce those notes, `"updates"` depends on the model you call. Pick `"titles"` for compact labels of current work, or `"updates"` to surface progress between tool calls.